**Decision guide: which official skill fits a codebase**

The claude-automation-recommender skill, part of the claude-code-setup plugin for Claude Code, scans a codebase and recommends automations. Its skills reference pairs codebase signals, meaning features or activities found in a project, with skills from official plugins.

- If the project uses React, Vue or Angular, the match is the frontend-design skill from the frontend-design plugin. It is meant for creating polished UI components, and the reference credits it with producing distinctive, high-quality UI instead of generic AI aesthetics.
- If the signal is Git commits, the match is commit from the commit-commands plugin, which creates git commits with proper messages. The same plugin has a second skill, commit-push-pr, for the full commit, push and pull request workflow.
- If the work is building plugins, the match is skill-development from plugin-dev.
- If the project calls for automation rules, the match is writing-rules from hookify.
- If the signal is feature planning, the match is feature-dev from the feature-dev plugin.

A project can show several signals at once. A Vue application whose team makes Git commits and plans features points to frontend-design, commit and feature-dev.

These five pairings are not the whole field of options. The reference notes that the skills it lists are only common patterns, and it tells Claude to run a web search for skill ideas suited to the particular tools and frameworks that the codebase uses.